`session.status_idled` and `vault_credential.refresh_failed` are two values of `event.data.type` in Claude Managed Agents webhooks, and each comes with the ID its branch needs. The first leads to fetching the session through the beta call `client.beta.sessions.retrieve(data.session_id)`; the second can raise an alert using `data.vault_credential_id`. In this Python example, `notify_user` and `alert_oncall` are your own functions.

```python
data = event.data
match data.type:
    case "session.status_idled":
        session = client.beta.sessions.retrieve(data.session_id)
        notify_user(session)
    case "vault_credential.refresh_failed":
        alert_oncall(data.vault_credential_id)
```